**`client.beta.organization.users`: retrieve, update and list (Anthropic TypeScript SDK, beta)**

In the Anthropic TypeScript SDK, the beta resource `client.beta.organization.users` works with the users of an organization. `retrieve(userID)` sends GET `/v1/organizations/users/{user_id}` and takes the ID alone. `update(userID, { ...params })` sends POST to that same path to change the user. Both give back a `BetaOrganizationUser`. `list({ ...params })` sends GET `/v1/organizations/users` and gives back a `BetaOrganizationUsersPage`.

```ts
client.beta.organization.users.retrieve(userID)              // BetaOrganizationUser
client.beta.organization.users.update(userID, { ...params }) // BetaOrganizationUser
client.beta.organization.users.list({ ...params })           // BetaOrganizationUsersPage
```